`cost_usd` is the figure in the summary line of the Claude Cookbook scheduled repository reviewer, a Python recipe on the Claude Agent SDK, that shows what a run cost. Watching it across a few cycles reveals which budget ceilings fit your repository, namely the caps for the baseline review and for the follow-ups in `scheduled_review.py`. The number is a client-side estimate and should not be read as billing data.